# How to Pick an Endpoint and Model ID for Claude on Amazon Bedrock or Google Cloud

Deploying a Claude model on Amazon Bedrock or on Claude Models on Google Cloud (Google managed) takes three decisions.

**1. Choose the endpoint type.** Amazon Bedrock has two types for Claude Sonnet 4.5 and later. Global endpoints route dynamically, and regional endpoints give guaranteed data routing. Claude Models on Google Cloud (Google managed) has three types: global, multi-region and regional.

**2. Look up the model ID for that platform.** The Google managed offering uses the same IDs as the Claude API, and Bedrock adds prefixes.

| Model | Google Cloud (Google managed) | Amazon Bedrock |
| :-- | :-- | :-- |
| Claude Sonnet 5.6 | `claude-sonnet-5-6` | `global.anthropic.claude-sonnet-5-6` |
| Claude Haiku 5.5 | `claude-haiku-5-5` | `anthropic.claude-haiku-5-5` |
| Claude Opus 5.6 | `claude-opus-5-6` | `global.anthropic.claude-opus-5-6` |
| Claude Fable 5.2 | `claude-fable-5-2` | `global.anthropic.claude-fable-5-2` |

A Bedrock entry is the model's ID on the bedrock-mantle endpoint. Where Bedrock serves a model only on its bedrock-runtime endpoint, the entry is the inference profile ID instead. The unprefixed IDs in the middle column also apply to Claude Models on Google Cloud (Anthropic managed), Microsoft Foundry and Claude Platform on AWS.

**3. Decide which lifecycle calendar to track.** Amazon Bedrock and Claude Models on Google Cloud (Google managed) each set their own model lifecycle dates. Anthropic's retirement commitments, such as "not sooner than December 21, 2027" for Claude Sonnet 5.6, apply to the platforms that Anthropic operates. A team running Claude Sonnet 5.6 on both Bedrock and the Google managed offering has two partner schedules to follow.